Schema migrations in a database assistant are unpredictable: a small table migrates in one second, a large one in fifteen minutes. The developer planned two copies of the tool, `migrate_fast` and `migrate_slow`, so that `claude-opus-5-6` wouldn't block on the long ones.

One tool is enough. With async tools on the Claude Messages API, nothing in a tool's definition marks it as async. The application chooses call by call, through the first result it sends. It can start the migration, give it a few seconds, and return an ordinary result if it finishes. Otherwise it replies with a running result and delivers the outcome later:

```json
{ "type": "tool_result", "tool_use_id": "toolu_01", "status": "running", "content": "Migration m-7 is still running." }
```

A tool that is always slow can get this reply on every call. The wait tool (`wait_20261101`) must be in `tools`, declared from the conversation's first request.